**I've been advising families for years, and once the estate documents exist I tend to treat the plan as done. Why would Anthropic's estate-and-tax-brief skill bother comparing documents with accounts?**

The skill, part of the Claude for Financial Advisors plugin, argues that documents alone don't tell you whether a plan is working. By its account, the mismatch between "what the documents say" and "what the accounts show" is where estate plans quietly fail, often unnoticed until it's too late to fix. That is why the brief sets the estate plan beside account titling and beneficiaries. Unfunded trusts, titling mismatches and beneficiary gaps are the kinds of mismatch it surfaces for the advisor, as prioritized flags, ahead of the meeting.